**Questions and answers on the privacy-legal `customize` skill**

*Which requests is it for?*
In the privacy-legal plugin of anthropics/claude-for-legal, the skill is intended for phrases such as "update my profile", "edit my playbook", "change my [thing]" and "customize". It adjusts risk posture, escalation contacts, the data processing agreement (DPA) playbook, privacy policy commitments, privacy impact assessment (PIA) house style, the data subject access request (DSAR) process and matter workspace paths.

*How does a user see what can be changed?*
`/privacy-legal:customize` tells Claude to list the profile in nine groups, summarizing each current value in one line: Company / who you are, Risk posture, People, DPA playbook, Privacy policy commitments, PIA house style, DSAR process, Workflow and Integrations. The user is then asked to choose a section or put the change in their own words.

*Where are matter workspaces and Slack settings kept?*
Matter workspaces are under Workflow, together with the intake path and the policy-monitor sweep cadence. Slack status is under Integrations, which also records document storage, the privacy tool and fallbacks.

*Does an edit stay within the privacy plugin?*
Company details do not. The name, industry, jurisdictions, practice setting and stage are shared across all 12 claude-for-legal plugins. The skill directs such edits to `~/.claude/plugins/config/claude-for-legal/company-profile.md` and has Claude say that all 12 plugins are affected.

*Can a section be deleted?*
No, the skill tells Claude never to delete one. For a user who wants a regime out of scope, Claude is to propose marking it `[Not currently in scope]` and to explain what flagging drops.